Claude for iOS, Anthropic's Claude app for iOS, supports quick-access shortcuts in three places on the system: the Lock Screen, the Control Center, and the Action button. A person adds the app to each of these areas through that area's own setup steps, after which Claude for iOS can be opened from there. All three options are available on iOS 18 and above.